# Worked Example: Finishing an FTO Triage Run

Suppose a user whose Role is Non-lawyer runs the freedom-to-operate (FTO) triage skill from the ip-legal plugin in Anthropic's claude-for-legal repository:

```
/ip-legal:fto-triage "an on-device speech recognition model for consumer wearables, US launch first"
```

Once the analysis is done, the skill directs Claude through these closing steps.

**Writing the body.** The prescribed tone is technically precise and element-by-element. Each flag attaches to a particular claim element or a known patent. The body has no hedging prose, because guardrails at the top and bottom of the memo set the scope. A reader should finish knowing what was examined, what was not, and the next step.

**Checking the role.** Before anything is issued, Claude reads `## Who's using this`. This user is a non-lawyer, so the output says it is a research triage, not legal advice. It warns that launching, continuing to sell, or investing on the triage alone brings legal consequences, including strict liability for infringement and enhanced damages for willfulness, and that patent counsel must evaluate first.

**Saving the memo.** With matter workspaces enabled and a matter active, the file goes here, and a one-line entry is appended to the matter's `history.md`:

```
~/.claude/plugins/config/claude-for-legal/ip-legal/matters/<matter-slug>/outputs/fto-triage-<subject-slug>-YYYY-MM-DD.md
```

Otherwise it goes here, and the path is surfaced to the user:

```
~/.claude/plugins/config/claude-for-legal/ip-legal/outputs/fto-triage-<subject-slug>-YYYY-MM-DD.md
```

**Closing with the decision tree.** The run ends with a next-steps decision tree, following `## Outputs` in the plugin's CLAUDE.md. Its five default branches are draft the X, escalate, get more facts, watch and wait, and something else. Claude adapts them to the speech recognition triage just produced, and the lawyer picks the branch.